**Q: I'm not much of a JavaScript person. Can I get Claude Code to build a mod for me, and is there special syntax for asking?**

There is no special syntax. In an interactive Claude Code session (v2.1.287 or later), describe the mod in your own words, for example:

```text
make a mod that shows the current git branch above the prompt
```

Claude writes the mod, a plugin whose code runs when Claude Code events happen, using a built-in skill named `plugin-authoring`. Claude can load that skill itself when you ask for a mod. If you prefer to load it yourself, run `/plugin-authoring` at the Claude Code prompt.